`allowClaudeInChromeWithManagedMcp` is a managed setting introduced in Claude Code 2.1.282. It permits `claude --chrome` to run alongside an exclusive `managed-mcp.json`, the managed MCP configuration file. The same release updated the error message that appears when Chrome is blocked so that it mentions `allowClaudeInChromeWithManagedMcp` by name.